The Fastly platform knowledge skill is one of the six skills in the Fastly Agent Toolkit, a plugin by Fastly in the Claude plugin marketplace. It gives a coding agent material on the Fastly edge cloud platform in seven areas: services, caching, WAF (web application firewall), TLS, DDoS, purging and API usage.